**If I have an active goal in Claude Code that's waiting on background work, will it keep polling and burning tokens forever?**

There's a limit. While background work keeps an active goal waiting, Claude Code asks Claude to check on that work. Each of these idle check-ins is a new turn that reads your full context, but they are capped at three per goal between your prompts.

If you don't want them at all, set `CLAUDE_CODE_GOAL_CHECKIN_MINUTES` to `0`:

```
CLAUDE_CODE_GOAL_CHECKIN_MINUTES=0
```

That value turns goal check-ins off.